**I have working fast mode code for Claude Opus 5.5. Is swapping the model name all it takes to try Claude Opus 5?**

No, Claude Opus 5 needs two more things on the Claude API. Fast mode, which raises output tokens per second at premium pricing, is in research preview for Claude Opus 5, while it is available for Claude Opus 5.5.

First, get access: contact your account manager. Second, add the `fast-mode-2026-02-01` beta header to your Messages API requests. The header accompanies the speed parameter and doesn't replace it, so a fast Claude Opus 5 request names `claude-opus-5` as the model, sets `speed: "fast"`, and carries the header. Expect different prices as well: $10 USD / MTok input and $50 USD / MTok output.